The Optimization Function Selection skill, part of the bio-research plugin in Anthropic's knowledge-work-plugins repository, rates cryo-EM tomography as a high-impact technology. Its reasoning is that extreme criticality for a niche equals high impact, even though the technique scores low on breadth of use. For communicating that value, the skill suggests the line "Enables 3D visualization of molecular machines in native cellular context."